**Q: I've written plenty of trace queries in Honeycomb. I assume the same query operations, like COUNT or RATE_SUM, carry straight over to OpenTelemetry metrics datasets?**

They don't. According to the `metrics-queries` skill in the Honeycomb plugin, listed in the Claude plugin marketplace, OpenTelemetry metrics datasets in Honeycomb follow rules that differ from those for trace/event datasets. On a metrics dataset, the skill says these are forbidden:

- bare `COUNT`
- `RATE_SUM`
- `RATE_AVG`
- `RATE_MAX`
- `CONCURRENCY`

Both of your examples are on that list, so a query that relies on bare `COUNT` or on `RATE_SUM` can't be reused as it stands against a metrics dataset. Querying these datasets is what `metrics-queries` covers.